Good Agent Skills share a short list of traits. They are concise, they are well-structured, and they have been tested with real usage. The purpose behind all three traits has two parts: Claude must be able to discover the Skill, and Claude must be able to use it effectively. A Skill that is tidy and brief but has never been tried on real tasks still lacks one of the three.